**Q: So with Cresta Conductor I describe the agent I want in ordinary language, and it walks me through the rest? Just checking I've understood.**

A: Yes, that matches how it works. Cresta Conductor is a natural language agent builder that helps teams turn complex business context into production-ready agents. Users describe what they want to build. Conductor then guides the work in stages, starting from a grounded blueprint and continuing through implementation, evaluation, and optimization. Its role therefore extends past the first draft of an agent into checking and improving it. Cresta, a customer experience company, built Conductor on Anthropic's Claude Agent SDK.